# Practice exercises: fix the Claude API request

Each exercise describes a request and a goal. Work out the change before reading the answer.

**1.** A request to a Claude 4.7 model sends `thinking: {"type": "enabled", "budget_tokens": N}` and receives `"thinking.type.enabled" is not supported for this model.`

*Answer:* Extended thinking is unavailable on Claude 4.7 and later. Use adaptive thinking and control it with `output_config.effort`.

**2.** The same code, updated to `{"type": "adaptive"}`, is pointed at a Claude 4.5 model and gets `adaptive thinking is not supported on this model`.

*Answer:* Claude 4.5 and earlier models that support only extended thinking need `"enabled"` with `budget_tokens`. Either mismatch is a 400 `invalid_request_error`.

**3.** An agent must use its weather tool, but the model doesn't support forced tool use, which is the `any` and `tool` values of `tool_choice`.

*Answer:* Set `tool_choice` to `auto`, name the tool in a `user` message, and confirm in code that Claude called it.

**4.** On that same model, one endpoint needs tool arguments that always fit a schema, and another needs the reply as fixed-shape JSON.

*Answer:* Keep `auto` for both. Strict tool use handles the arguments, and structured outputs handle the reply.

**5.** Two older agents declare `computer_20250124` and `computer_20251124`. Both are moving to a model that supports the computer use toolset.

*Answer:* Both switch to `computer_toolset_20260801`. Renaming the type doesn't finish the work, since the migration from `computer_20251124` calls for additional changes afterward.